**Q: Are memory stores GA? And do I need to set a beta header by hand in Python?**

They were not generally available as of April 24, 2026, the date of the Claude Cookbook guide "Build agents that remember your users". At that point, memory stores, the containers of text files that let an agent keep notes about a user between sessions, were part of the Claude Managed Agents public beta. The API may change before general availability, so expect that your integration might need updates.

You don't set the header yourself in the Anthropic Python SDK. An `anthropic-beta` header is required, but the SDK adds it automatically for every method under `client.beta`. That covers calls such as `client.beta.memory_stores.create(...)` and `client.beta.sessions.create(...)`.